The 30-day data retention requirement applies to Claude Fable 5.2, which isn't available under a legacy zero data retention (Legacy ZDR) arrangement unless Anthropic expressly authorizes it. An organization or workspace that runs Claude Opus 5.5 under Legacy ZDR has two options before switching models: enable 30-day retention for a workspace, or contact its Anthropic account team. If it does neither, the Claude API answers every Claude Fable 5.2 request with a 400 `invalid_request_error`.